**Pull request description: log refusal reasons for the Claude Haiku 5.5 reply streamer**

**Summary.** Our Python service streams replies from Claude Haiku 5.5 (`claude-haiku-5-5`) through the Messages API on the Claude API. This change records why a stream was refused and gives the user a notice.

**Why.** Safety classifiers can stop a response while it streams. That behavior is always on in the Messages API, so any of our streams can end with `stop_reason` `"refusal"`. Until now we ignored the stop reason.

**Change.** The function below takes the parsed JSON of a stream event. The reason lives in `stop_details` on `message_delta`, as `category` and `explanation`, and either can be `null`.

```python
def refusal_info(event: dict):
    if event["type"] != "message_delta":
        return None
    delta = event["delta"]
    if delta.get("stop_reason") != "refusal":
        return None
    details = delta.get("stop_details") or {}
    return {
        "category": details.get("category"),
        "explanation": details.get("explanation") or "This response was stopped.",
    }
```

When the function returns a value, the caller replaces the partial text and drops the declined turn from the history.

**Alternative considered: rely on fallback.** Fallback continues on another model to get an answer. It can't replace this handler on Claude Haiku 5.5. Server-side fallback, which retries inside the API, isn't available for this model. Client-side fallback, which retries in the SDK, picks up only some of the refusals in a stream.

**Follow-up.** Before we add client-side fallback, someone should read the Python SDK's entry in the Client-side fallback reference. It lists the retried stream refusals for each SDK, so another language's list isn't a safe guide.